The deploy script for a wine importer's tasting-notes plugin has two blanks left: where the very first build should go, and which ID to save afterward.

With the Plugins API in a Claude Enterprise organization, and a key holding `read:plugins` and `write:plugins`, the script first lists the organization's `manual` marketplaces, since Git-synchronized ones accept no uploads. It then creates the plugin.

```
GET /v1/organizations/plugin_marketplaces?owner_type=organization&source=manual
POST /v1/organizations/plugins
```

The chosen marketplace's ID goes into the `POST` as `marketplace_id`. Leaving `marketplace_id` out places the plugin in the library marketplace instead.

That first build becomes the served version, the one members receive, and the ID to save is `latest_version_id` from the response. Being served does not make the plugin available: a new plugin inherits its marketplace's default installation setting, which is `not_available` unless someone has set one.